**Q: We've got someone whose spend limit was bumped automatically. Can Terraform tell me what their limit goes back to afterwards?**

It can tell you what the revert will do. In the `anthropic_effective_spend_limits` data source of the Anthropic Terraform provider, `items.auto_raise.reverts_to` describes the effect of reverting an automatic raise, and it has two variants. With the `amount` variant, the revert restores the per-user limit that the member had before the raise. That earlier value is in the nested `amount` field, a non-negative integer decimal string in the minor unit of the limit's `currency`. With the `inherited` variant, the revert removes this limit so that an inherited one applies again.